**Seeing both `user_profile_billing_not_authorized` and 401s after a teammate trimmed our testers. Same cause?**

They can be. Removing a test user from a Linked billing app (in beta on the Claude API) ends each connection that person approved, and the fallout takes two forms:

* New requests that bill the organizations they connected are refused with `user_profile_billing_not_authorized`. Those requests typically stop within about 10 seconds of the removal.
* A request that uses an ended connection's access token can get a `401 authentication_error` instead.

Check whether the failing requests bill organizations that the removed tester had linked. The 10-second figure is typical and approximate, so the refusals may not begin at the exact moment of removal.